**Prompt caching**

Prompt caching is a Claude API feature that caches large context in order to reduce costs. A typical candidate is a long document placed in the system prompt, which an application then asks about across several requests. The feature is switched on with `cache_control`, set either at the top level of a Messages API request or on particular content blocks.